A public link on an artifact blocks Claude Code from syncing a design system to it, and so does lacking both ownership and editor status. When a colleague owns the artifact, ask them to take down the public link or add you as an editor, whichever is needed. These access rules govern every `/design-sync` run that targets an artifact already on claude.ai.